**Keeping each end user's tokens separate in Claude Managed Agents**

When many people use the same agent application, one user's Slack, GitHub or Linear token must not mix with another's. Claude Managed Agents gives each end user a dedicated container for credentials. Registration happens a single time, and every later session for that person refers to the container by its ID. This container is called a vault.